An engineer at a fleet-scheduling company has been working in a side workspace of the Claude Console and is about to submit the product's OAuth app for review, so that dispatchers at customer firms can log in with Claude accounts. Two checks for Sign in with Claude (in beta) apply to her.

The first is where she is working. The Console can send a review only from the organization's default workspace, so she switches to it.

The second follows from the app's type. The product runs a back-end server, so the app is a confidential client, and a confidential client needs client authentication set up before publishing. On the **Client authentication** tab she either creates a client secret or configures a signed JWT, called a client assertion, issued by an identity provider. A public client sends no credential and skips that setup.